`claude mcp login <name>` and `claude mcp logout <name>` were added in Claude Code 2.1.186 (June 22, 2026). They handle authentication for MCP (Model Context Protocol) servers from the CLI, so the interactive `/mcp` menu does not have to be opened. The release included `--no-browser` stdin redirect support for completing the login over SSH.

```
claude mcp login <name>
claude mcp logout <name>
```